**Checking subagent findings before the orchestrator uses them**

Results from parallel subagents are challenged before they reach the main agent in Anthropic's orchestration-mode example (Claude API, Python SDK). After all first-round subtasks finish, further subagents run through the identical code path, each prompted to disprove one result by working out its claims independently with bash. The prompt treats uncertainty as grounds for refutation and asks for a summary of `refuted: <why>` or `confirmed: <why>`. Finding and verdict both go back to the orchestrator for joint weighing. This second round is the verification wave, whose prompts are built by `verify_prompt_for`.